The session lifecycle in Claude Managed Agents (beta) has two steps. A session, which is an agent instance within an environment, is first created, and then a user event is sent to it to start work. The optional `initial_events` field on the create call merges these steps into one request. The SDKs spell the field differently by language: Python uses `initial_events`, Java and PHP use `initialEvents`, and C# and Go use `InitialEvents`.